A small publisher keeps manuscripts as PDFs on the server that runs its Java editing tool, and a developer needs to send one of them to Claude Platform. Her draft code assembles the upload request by hand, boundary strings included.

The Anthropic Java SDK accepts files through the `com.anthropic.core.MultipartField` class, which holds the content and its content type. For a file on disk, `Files.newInputStream` supplies the value. The field goes into `FileUploadParams`, and `client.files().upload(params)` returns a `FileMetadata` object. Both of those classes come from `com.anthropic.models.files`. Here `client` is an `AnthropicClient`.

```java
import com.anthropic.core.MultipartField;
import com.anthropic.models.files.FileMetadata;
import com.anthropic.models.files.FileUploadParams;
import java.io.InputStream;
import java.nio.file.Files;
import java.nio.file.Paths;

FileUploadParams params = FileUploadParams.builder()
    .file(
        MultipartField.<InputStream>builder()
            .value(Files.newInputStream(Paths.get("/path/to/file.pdf")))
            .contentType("application/pdf")
            .build()
    )
    .build();

FileMetadata fileMetadata = client.files().upload(params);
```